**Error: "Multiple anthropic-allowed-org-ids headers"**

"Multiple anthropic-allowed-org-ids headers" is a header configuration error in Tenant Restrictions, the network-level access control for Claude on Enterprise plans and Console organizations. It comes with a 400 status and means that a header name appeared more than once on the same request. To fix it, configure the network proxy to overwrite each header instead of appending a duplicate.